**`aqua-discover`: AQUA stage 1**

`aqua-discover` is stage 1 of AQUA, the staged workflow in the Aqua plugin for Claude, and its job is to define the project. It begins by capturing three things: the goal, the problem being solved and the users. After that it settles the technology direction, which can happen in either of two ways. It takes the stack preferences that the user has, or it researches options.